`mcp__claude_ai_Apollo_MCP__apollo_contacts_create` is called by the Apollo plugin's `sequence-load` skill once for each enriched person, creating an Apollo.io contact. The skill passes these fields:

```
first_name, last_name, email, title, organization_name
direct_phone or mobile_phone   (if available)
run_dedupe: true
```

All created contact IDs are collected, since the next step of the skill uses them to enroll the contacts in the outreach sequence.